Three fields are all that `/pre-meeting`, a skill in Anthropic's Claude for Financial Advisors plugin, requests from an alternative-investments platform whose holdings the prep doc has not otherwise read. One is a count of the household's alternative positions. Another is their total value as the platform itself reports it, each figure carrying an as-of date. The last lists upcoming capital calls with amount and due date. Since holdings are taken as they currently stand, no review window applies to this held-away alts read.